**String values in a plist or registry policy for Claude Desktop on 3P**

A macOS plist or Windows registry policy for Claude Desktop on third-party (3P) can hold every configuration value as a string, booleans and arrays included. Native booleans and integers work too: `<true/>`, `<false/>`, or `<integer>` in a profile, and `REG_DWORD` in the registry. Those native forms are the ones the app's own export writes. The Linux managed file and a bootstrap server's response are different, since both take JSON values.